One Apollo credit per person is the cost of people enrichment when Apollo.io is used through its plugin for Claude Code and Cowork. For bulk enrichment, performed by `/apollo:prospect` and `/apollo:sequence-load`, the rate is 1 credit for each person in the batch. `/apollo:enrich-lead` also relies on people enrichment, so all three skills can spend credits. The README of the Apollo plugin states that users are always warned before credits are consumed.